**What can I pass as the file when uploading with the Anthropic TypeScript SDK?**

*I'm new to `@anthropic-ai/sdk`. My file lives at a URL. Do I have to save it to disk before calling `client.files.upload()`?*

No. File upload parameters, such as `file` in `client.files.upload()`, take four kinds of value: a `File`, a `Response` from the built-in `fetch`, an `fs.ReadStream`, or whatever the SDK's `toFile` helper returns. For a remote file, hand over the `fetch` response itself:

```typescript
import Anthropic from "@anthropic-ai/sdk";

const client = new Anthropic();

await client.files.upload({
  file: await fetch("https://somesite/file")
});
```

An `fs.ReadStream` suits a file that is already on disk when you have access to Node's `fs`, and a `File` instance works where the web `File` API is available.